# Questions and answers: what the beta organization Analytics data includes

These questions concern the conditions attached to data in the Claude API's beta organization Analytics API.

**Do artifact counts cover the same products on every date?**
No. Counting of Claude Code and Cowork artifacts starts on 2026-08-17. Any earlier day holds only claude.ai chat artifacts, so a comparison across that date compares different coverage.

**Which artifact type do Claude Code and Cowork artifacts appear under?**
They report under `text/html`.

**Is the artifact response a top list that needs paging?**
It is neither ranked nor paginated. Artifacts are bucketed by canonical MIME type, with 8 values including `other`, crossed with shared versus private. That space is small and finite, so the response returns every non-empty bucket.

**When is a user's activity counted as Chat and Cowork unified?**
`BetaAnalyticsChatCoworkUnifiedChatMetrics` covers chat activity, and `BetaAnalyticsChatCoworkUnifiedSessionsMetrics` covers Cowork session activity, both recorded while members had Chat and Cowork unified turned on. For one user on one day, `BetaAnalyticsChatCoworkUnifiedMetrics` puts chat activity in `chat` and Cowork session activity in `sessions`.

**Does the same condition apply to connectors?**
Yes. `BetaAnalyticsConnectorChatCoworkUnifiedChatMetrics` and `BetaAnalyticsConnectorChatCoworkUnifiedSessionsMetrics` describe a connector's use recorded while members had Chat and Cowork unified turned on. The daily object, `BetaAnalyticsConnectorChatCoworkUnifiedMetrics`, keeps use in chat conversations under `chat` and use in Cowork sessions under `sessions`.